**Matching an out-of-band permission reply to its request (TypeScript Agent SDK)**

An application can answer a permission request over its own channel, such as a signed HTTP POST, rather than through the SDK. The Claude Code process then needs a way to pair that `control_response` with the `control_request` it answers, so the reply has to repeat the envelope's `request_id`. On Claude Code v2.1.199 or later, the TypeScript Agent SDK gives that value to the `canUseTool` callback as `requestId`.

```typescript
const { requestId } = options; // echo this in the control_response you send
```